**Listener file pattern in the Claude Agent SDK email-agent demo**

A listener file in the email-agent demo (anthropics/claude-agent-sdk-demos) is a TypeScript module with two exports. `config` identifies the listener and names the event it reacts to. `handler` is an async function that receives the email and a `ListenerContext`, filters the email itself, and then calls context methods to act.

```typescript
import type { ListenerConfig, Email, ListenerContext } from "../types";

export const config: ListenerConfig = {
  id: "unique_id",
  name: "Listener Name",
  enabled: true,
  event: "email_received"
};

export async function handler(email: Email, context: ListenerContext): Promise<void> {
  if (!email.from.includes("example@email.com")) return;

  await context.notify("Notification message", {
    priority: "high"
  });

  await context.starEmail(email.messageId);
  await context.markAsRead(email.messageId);
}
```